**If cancel takes effect immediately on a Claude Managed Agents dream, the `usage` I read right after it is the final number, isn't it?**

Not necessarily. The status changes to `canceled` at once, but work that was already in flight can keep updating the dream's `usage` fields for a few seconds while it winds down. This applies to dreams, the research preview jobs that rebuild a memory store from past sessions.

For the final count, keep retrieving the dream until `usage` stops changing. A Python sketch:

```python
import time

client.beta.dreams.cancel(dream.id)
previous = None
while True:
    dream = client.beta.dreams.retrieve(dream.id)
    if dream.usage == previous:
        break
    previous = dream.usage
    time.sleep(10)
```

C# and Go name the field `Usage`.